If a line were simply left out of a plant's ERP scope, a reader would take the absence to mean "nothing to configure," even when the question was still open. For that reason the `onboarding` skill of Claude for Manufacturing keeps every line in the `### ERP scope` section of the plant profile. An unanswered one is added to the gaps list, and its value is written as **not set**.